A conversation of a few minutes that did the job of several days' work, or that brought out insights which would have stayed hidden: this was the "aha!" moment shared by every person interviewed across eight startups, however widely or narrowly their teams had deployed Claude in Slack. The product involved was Claude Tag, and the finding comes from Anthropic's Claude Tag guide for startups, published November 13, 2026.